A ferry operator's timetable assistant is moving from hosted Claude Managed Agents to a server that the company runs itself, and its developer has started sketching a hand-written HTTP wrapper for the new backend. The wrapper isn't needed. A self-hosted Claude Managed Agents server uses the hosted service's routes, event stream, and error format, so the SDK works with both deployments.

The developer's time is better spent checking the application against four kinds of difference: features that only self-hosting has, hosted features that it lacks, features that behave differently, and features that need a server setting first. The inference provider belongs on that checklist too, because some features, among them web tools and fast mode, depend on which provider the server uses.